An explicit request for parallel tool use is a user message that names the behavior outright. In the Claude API it encourages Claude to return several tool calls together in one response, and it can be written into whichever specific messages call for it. This example covers three cities:

```text
Please use parallel tool calls to get the weather for Paris, London, and Tokyo at the same time.
```